Mei has two Claude Code sessions open, one in her mobile app repository and one in the backend repository. She saves git details to a single fixed temp file to keep the bottom bar fast, and now the app session sometimes shows the backend's branch.

The bar is the Claude Code status line, driven by her script, and the trouble is the filename. A cache filename for a status line script has two requirements. It must stay the same across invocations within one session, so that later runs find what earlier runs stored. It must also differ between sessions, so that concurrent sessions in different repositories don't read each other's cached git state. A fixed name meets only the first. Adding the `session_id` from the JSON input meets both:

```bash
CACHE_FILE="/tmp/statusline-git-cache-$SESSION_ID"
```